A site coordinator setting up clinic appointments needs a grid showing which tests happen at which visit. In protocols drafted with the clinical-trial-protocol skill from Anthropic's anthropics/healthcare repository, that grid is the Schedule of Activities (SoA), Section 1.3. The skill specifies a table of 15 columns and 20 rows. The first column is Procedures. After it come Screening (Day -28 to -1), then Baseline/V1 (Day 1), where V1 is the first numbered visit. Treatment Visits follow, numbered V2-N with their timing and ± windows, and Follow-up Visits come last, also with ± windows. To plan a given appointment, the coordinator finds the visit's column and reads down it to see which procedures are marked.